Devon is experimenting with the road trip planner quickstart from Anthropic's claude-quickstarts repository. During the README's step 2, the vault demo, he made a flip to one of the vendor credentials. Now he wants to run setup again and worries his change will be overwritten.

It will survive. After `ant apply` finishes, `./agents/setup.sh` adds two `environment_variable` credentials to the vault. Each has an `injection_location`, the part of the request where the key is placed, hardcoded to what the vendor documents: header for the National Park Service and body for Windy. Those two credentials are created once and then left alone. A later run of setup does not touch them, so Devon's flip from step 2 stays in place.